**`agent.system` on `ant beta:sessions create` and file loading**

`agent.system`, the system prompt field inside the `agent` object of `ant beta:sessions create` (which creates a session in the beta Managed Agents API), is one of the nullable strings that Anthropic's `ant` CLI can't fill from a file through a stdin body. An `@path` placed there is sent as plain text rather than replaced by the file's contents. Loading works when the whole object is supplied as a flag, with `...` standing for the agent's ID:

```sh
--agent '{type: agent_with_overrides, id: ..., system: "@./prompt.txt"}'
```